Newfront, an insurance platform, first came to Claude while searching for an AI to power its benefits chatbot. For that search the company had compiled twenty critical customer questions that existing AI models struggled to answer. According to Anthropic's Newfront case study, the questions covered three areas: specific benefit plans, insurance terminology and complex coverage scenarios.